Why did product decisions at Medallion keep waiting on the same few people? A product manager joining the company might ask this after hearing that features once stalled until someone could confirm an insurer's requirement. Medallion automates provider credentialing, licensing, and payer enrollment, and much of that depends on undocumented rules about payers and state regulations. Historically, the answers lived with a small group of in-house healthcare domain experts. Because engineers needed those answers before building a process into the product, the experts became an ongoing human bottleneck for core product development decisions. Anthropic's September 14, 2026 article describes this as the problem that Claude Tag, which brings Claude into Slack as a teammate, now addresses by sitting in that loop.